A podcast network runs its Claude link to an episode-metadata server in two places, a Kubernetes cluster and a Docker Compose host. Both log the same warning about a connection from a non-local address, and the developer wonders whether to silence it everywhere.

In MCP tunnels for Claude Enterprise, the proxy's warning `connection from a non-loopback address` means different things on each install type.

On Helm, something other than the pod's tunnel client connected to the proxy. She checks that `networkPolicy.ingress.enabled` is `true` and that the cluster's network plugin enforces NetworkPolicy. After editing a setting, she applies the change.

On Docker Compose, the warning appears for each request. It's expected when `peer_addr` is the address of the `tunnel-client` container, so she compares that field with the container's address.